**Q: My script parses `claude -p` JSON output. When background work kicks off another turn, where can I read the first turn's answer?**

Read the `earlier_results` field. Claude Code 2.1.353 (December 18, 2026) added it to the JSON output that you get from this command:

```bash
claude -p --output-format json
```

When background work starts another turn, `earlier_results` holds the answers of the earlier turns, so the first turn's answer is available there. The field was added for that situation and for the `json` output format of `claude -p`. Your script needs Claude Code 2.1.353 or later to see it, which `claude --version` confirms.